Before opening a second shop, a bakery owner asks Claude to investigate neighborhoods, rents, and competitors using Research mode. She is on the Pro plan, and she notices that these investigations eat through her allowance faster than ordinary chats do. She wants to know whether they can continue when the allowance is gone.

They can, with usage credits: the pay-as-you-go option for the Pro, Max, and Ultra plans, enabled in Settings > Usage and billed at standard API rates. In Research mode, usage credits apply once the plan's included limits are exceeded. The faster consumption she noticed is also expected, because Research sessions may use tokens more quickly as they run multiple searches and comprehensive analysis. A monthly spend limit, set with "Adjust limit," caps what she can be charged in usage credits.